**Reasons that accompany `unreadable` in Inference hooks**

`sensitivity_labels.type` set to `unreadable` says an uploaded file can hold a Microsoft Purview label, yet something in the file kept Anthropic from reading one. It appears in file frames, the upload requests sent by Inference hooks (Claude Enterprise; file checks are beta). `reason` is one of:

- `encrypted`: encrypted or rights-protected, though not every such file reports it.
- `legacy_binary`: older binary Office format with no readable label; a readable one gives `found`.
- `damaged`: the file is damaged.
- `too_large`: label data or its structure exceeds what the read allows, unrelated to your file size limit.
- `null`: nothing else fits.

```json
{ "type": "unreadable", "reason": "damaged" }
```